`ai-readiness`, the private-equity skill in Anthropic's anthropics/financial-services repository, includes a simple test within its gate question on whether an AI use case can be piloted in 30 days. The pilot it has in mind involves one team, one workflow and off-the-shelf tooling. According to the skill, if the answer starts with "first we'd need to...", the use case is not a quick win.